**Discord plugin for Claude Code: what top-level keys go in `access.json`?**

There are eight: `dmPolicy`, `allowFrom`, `groups`, `mentionPatterns`, `ackReaction`, `replyToMode`, `textChunkLimit` and `chunkMode`. The file lives at `~/.claude/channels/discord/access.json`. The first three decide who can reach the bot by DM and which guild channels it is active in. `mentionPatterns` lists regexes that count as a mention, `ackReaction` sets the reaction added on receipt, and the last three govern how long replies are split and threaded. A file using all eight looks like this:

```json
{
  "dmPolicy": "pairing",
  "allowFrom": ["184695080709324800"],
  "groups": {
    "846209781206941736": {
      "requireMention": true,
      "allowFrom": []
    }
  },
  "mentionPatterns": ["^hey claude\\b"],
  "ackReaction": "👀",
  "replyToMode": "first",
  "textChunkLimit": 2000,
  "chunkMode": "newline"
}
```